The preferences screen in Aisha's desktop assistant has two kinds of switches. Some should change the conversation that is running now, and others should still hold when the user opens the app next week.

The `Query` object in the TypeScript Agent SDK has a method for each kind. `applyFlagSettings(settings)` merges settings into the session's flag settings layer at runtime, and is only available in streaming input mode.

```typescript
// q is the Query for a session in streaming input mode
await q.applyFlagSettings({ effortLevel: "high" });
```

For values that must last, `updateSettings(source, settings)` writes to disk. It stores one allowlisted key in the project's local settings file or the user settings file, with `source` set to `'localSettings'` or `'userSettings'`, so the value persists for later sessions. Aisha cannot save arbitrary keys this way, and she needs TypeScript SDK v0.3.257 or later, which bundles Claude Code v2.1.257.